Cloning a repository drops an entire tree of possibly executable files at whatever destination it is given. Accordingly, Claude Code leaves `git clone <url> ~/tools` in its Bash sandbox even with `git *` excluded, while `git clone <url> vendor/lib` runs outside. A path argument that is absolute, begins with `~`, or includes a `..` segment can keep `git clone`, `git init`, `git worktree add`, `git worktree move`, or `git bundle create` sandboxed. The rule limits entries in `sandbox.excludedCommands`:

```json
{ "sandbox": { "excludedCommands": ["git *"] } }
```